**`get_alerts` when a state has no alerts (Python MCP weather server)**

`get_alerts`, a tool in the Model Context Protocol (MCP) weather server tutorial for the Python SDK (2.4.0 or higher), treats "no alerts" as an empty list and not as an error. It returns an ordinary `CallToolResult`, the object that holds a tool's text and structured data. The structured content has an empty `alerts` list, and the text reads `No active alerts for {state_code}.` with the uppercase state code filled in.

```python
if alerts.alerts:
    text = "\n---\n".join(format_alert(alert) for alert in alerts.alerts)
else:
    text = f"No active alerts for {state_code}."
return CallToolResult(
    content=[TextContent(type="text", text=text)],
    structured_content=alerts.model_dump(mode="json"),
)
```